**Runbook: removing a retired service's credentials from a Claude Tag Bundle**

Use this runbook when your organization stops using a service and its secrets should leave a Bundle. It relies on the Claude Tag API, which is in beta and open only to Claude Enterprise organizations. All paths below follow `https://api.anthropic.com/v1/organizations/claude_tag/bundles/{bundle_id}`.

1. **List the credentials.** Send `GET /credentials` and pick out the ones whose `allowed_hosts` name the retired service. Credentials with `read_only` set to `true` can be read like any other.

2. **Confirm what each one covers.** For an editable credential, `path_prefixes` shows its paths. A read-only credential always comes back with `path_prefixes` as `null`, because the API doesn't reveal its paths. Open it in claude.ai to see them before you decide that it can go.

3. **Delete the editable ones.** Send `DELETE /credentials/{credential_id}` for each.

4. **Send the read-only ones to a person.** The API answers a delete, or an update, of a read-only credential with `400` and `credential_read_only`. Someone has to remove it in claude.ai. Expect this step for any `auth.type` outside `bearer`, `basic`, `gcp_service_account_key` and `oauth2_jwt_bearer`, such as `aws_sigv4` or `oauth2_authorization_code`. It also applies to credentials with a setting that the API lacks, such as an HTTP method limit, another port or extra JWT claims.

5. **Count before adding the replacement.** A Bundle accepts new credentials until it holds 100, and the ones that people added are part of that total. If the Bundle is still full, the request that adds the new service's credential fails with `400` and `credential_limit_exceeded`.